Even **Can view**, the see-only setting for claude.ai's Security posture page, exposes the full set of comments that the page displays to an Owner, and **Can manage** does the same. A member's role has no effect on which comments appear. Granting either setting therefore hands over comments that other members saved, along with any comment saved before the member got access. Both settings belong to the **Security posture** row on a custom role's **Admin permissions** tab.